**Modeling permissions: one role column or two?**

*I'm sketching a schema for Compliance API user data. I planned a single `role` column fed by `organization_role`. Does that capture everything?*

It captures half. The Compliance API has two independent axes. `organization_role` on a user record is the built-in membership level within the listed organization. Custom role-based access control (RBAC) role assignments are separate and come from List roles.

The built-in level is one of nine values:

- `admin`
- `billing`
- `claude_code_user`
- `developer`
- `managed`
- `membership_admin`
- `owner`
- `primary_owner`
- `user`

Store that value per user and organization, because it applies to the organization you listed. Put the custom RBAC data from List roles in its own table rather than the same column.